**Q: I've hand-written the "call model, run tool, feed result back" loop plenty of times. How much of that do I write in the Claude Agent SDK workshop's guided demo?**

None of it. The guided demo in Anthropic's Agent SDK workshop takes one task, a company briefing, and improves it by layering Claude Agent SDK primitives, and no stage requires you to write an agentic loop.

Each layer adds a distinct capability. Tools let the agent search data sources. Sub-agents, which are workers with isolated context windows, handle research and fact-checking. Hooks paired with a persistence tool give it memory across sessions. You enable the layers in order through three switches in the Python file `config.py`, re-running `./workshop demo` after each:

```python
ENABLE_TOOLS = True
ENABLE_SUBAGENTS = True
ENABLE_MEMORY = True
```